**Sorting exercise: which Claude API changes can arrive without a new version?**

The Claude API's versioning policy draws a line. Inside one `anthropic-version`, existing input and output parameters are preserved, and documented usage generally keeps working. Additions and some adjustments remain allowed. Sort each change below as "possible within a version" or "came with a new version".

**A. A request gains an optional input.** Possible within a version. Callers that omit it send the same requests as before.

**B. A stream contains an event type that the client has never seen.** Possible within a version. Streaming event types are an enum-like output, meaning a value drawn from a set of variants, and Anthropic may add to that set.

**C. A specific error type starts to occur under different conditions.** Possible within a version. Pinning the header does not lock error conditions.

**D. A response carries additional values.** Possible within a version.

**E. Admin API RBAC (role-based access control) roles stop returning `name`.** This took away an existing output, and it came with version `2026-10-21`, where `display_name` took over. The same version swapped `roles` for `role_ids` on RBAC groups.

**F. `actor.email` vanishes from a report.** This also came with `2026-10-21`. Both the per-user usage report and the per-user cost report of the Claude Enterprise Analytics API dropped it, and `actor.email_address` is the field to read.

Items A to D are the cases a pinned client has to tolerate at any time. Items E and F are the kind to look up in the version history when changing the header value.